Priority Tier on the Claude API falls back to the standard tier automatically when requests go beyond an organization's committed capacity. That capacity is the number of input tokens and output tokens per minute in the organization's existing Priority Tier commitment. The standard tier is the API's default, with best-effort availability. A Messages API response reports the tier that was assigned in the `service_tier` field of its `usage` object. Priority Tier commitments are no longer sold.